"Consent needs to be informed to be worth anything." For that reason, an approval prompt shown before a skill sends email should spell out how many messages there are, who receives them, what amounts are involved and which account they go out from. A bare "Ready to proceed?" hides all of that, and one bad outcome costs every approval gate in the plugin its credibility. This warning about vague gates appears in `gotchas.md`, a reference file for the build-agent skill of Anthropic's Small Business plugin.